If the Verification Portal never asked you about protected health information (PHI), one requirement is still open: ask your Anthropic account team to record that your organization doesn't process PHI. When the portal does ask, its prompts handle this. The record gives up HIPAA readiness for that organization, and together with accepted terms it is what grants Enterprise Frontier Safeguards (EFS, in beta) on Claude Platform on AWS. Companies holding both a Business Associate Agreement and Legacy Zero Data Retention should use a new organization and not confirm this for their current one.